# Troubleshooting: Expected Spans Are Missing From Claude Traces

OpenTelemetry tracing on Claude Platform comes in two kinds. SDK tracing is produced by the Anthropic SDK, and API tracing is produced by the Claude API. A span is one step in a trace. When an expected span is absent, first check whether the kind of tracing you enabled captures that step.

**Server tools or MCP connector tools don't appear.**
These tools are run by the Claude API, and SDK tracing doesn't capture them. Only API tracing does. The same is true of Managed Agents turns and of each model run within a request. To enable API tracing, someone with Admin permission adds a destination in the Claude Console or with the Admin API.

**Client tools or file uploads don't appear.**
API tracing doesn't capture client tools run by the tool runner, tools in a self-hosted sandbox, or other SDK requests such as uploading files. Add SDK tracing: install the Anthropic SDK and register a tracer provider in code. SDK tracing by itself needs no permission, but using it together with API tracing requires Admin.

**Requests from a service built on the OpenAI SDK don't appear.**
SDK tracing sees only clients that use the Anthropic SDK. API tracing covers any client, including the OpenAI SDK, so enable it for this traffic.

**API tracing isn't an option on your platform.**
Its support is limited to the Claude API, Claude Platform on AWS, and Claude Models on Google Cloud (Anthropic managed).